**Is `media_type` sniffed from the file or copied from the client?**

*Long-time backend dev; I need to know before writing type and size limits for uploads.*

It can be either. For the file frames sent by Inference hooks file checks (in beta, for Claude Enterprise organizations with **Check files** on), `file.media_type` is best effort. Anthropic reads it from the bytes where it can, falls back to the caller's claimed type, and sends `application/octet-stream` if neither yields one.

`file.size_bytes` is an integer or null. The number can be one the caller reported, and it's `null` if Anthropic doesn't know the size when sending the frame. Guard the comparison, as in this Python:

```python
size = frame["file"]["size_bytes"]
size_known = size is not None
```